**Anatomy of a local session object in the Compliance API**

Claude Enterprise organizations can use the Compliance API to list local sessions, which are conversations that run on users' machines in products such as Cowork in Claude Desktop and Claude Code. Coverage of some products is in beta. Reading these records correctly starts with knowing what one record stands for.

*Unit of identity.* Each local session maps to a single client session ID. When a user opens a new conversation in the client or clears its context, a fresh session record begins. The `id` is an opaque string whose format might change without notice, so code should not parse it.

*Who and where.* `user.id` is present on every session and remains after the account is deleted. `user.email_address` is less durable: it is `null` once the account has been deleted, or once the user no longer belongs to an organization that your key can read. `workspace_id` is `null` for a session that had no associated workspace.

*What is captured.* A local session is recorded as the sequence of Claude API calls, also called inference calls, that the client makes during the conversation. Retention is applied call by call rather than to the session as a whole. The server keeps no lifecycle status for these sessions, so the object has an `updated_at` field and no `status` field. Retention alone determines whether a session is visible.

*Timestamps.* Both timestamps are UTC. `created_at` marks the earliest call still retained, and `updated_at` marks the last call. As the oldest calls pass out of the retention period, `created_at` moves forward while `updated_at` is unaffected. After the final call ages out, the session is not returned at all. Since `created_at` can differ from one run to the next, repeated walks of the list should be deduplicated on `id`.